**The developer portal's ten submission steps**

The developer portal at claude.ai/directory/manage takes an MCP connector submission for the Claude Connectors Directory in ten steps: Connection, Tools, Listing, Use cases, Company, Authentication, Data handling, Test & launch, Compliance, and Review and submit. Progress saves automatically in the browser as the submitter moves between steps. Within a browser session, earlier steps can be reopened without losing work.